**Keeping drafted or edited skills without Save to claude.ai**

A skill drafted by Claude, or changed by the user inside Claude for M365, has no current file to fall back on. If an administrator on Windows plans to undo a store swap (reversing the restore of an earlier store) and **Save to claude.ai** is absent from the menu, its text must be copied beforehand. Unmodified skills are simpler, because their original files can be added again later through **Upload skill**. To reach the text of the others, open the **Skills** menu, hover over the skill and select the pencil icon, which is **Edit skill**.